A menu-translation app keeps a shared glossary of dish names that every restaurant benefits from. The script that rebuilds it reuses the request helper from the largest restaurant's flow, so that restaurant's Claude organization would be charged, and the API accepts the requests.

Acceptance doesn't make the charge allowed. Linked billing, a beta feature of Claude Platform OAuth, may be used only for usage that the customer directs: the Claude usage that the customer and their users cause in the product. The operator's own usage, such as testing, evaluations, or work for other customers, must not be billed to them. The Claude API can't check this, so the operator is responsible.

The glossary script should send its requests with no `billing_policy`, or with `bill_to` set to `self`, so that the app's own organization pays.